**Code review: credential handling in a sandbox-per-session launcher**

The change under review launches one container for each Claude Managed Agents session on a self-hosted environment, where tools run on the team's own infrastructure. Inside the container, the Python SDK's `EnvironmentWorker.handle_item()` services the work item that was already claimed. The author described the design this way: the launcher writes each work item's `secret` to a volume that all containers mount, prints it at debug level, and sets the environment key on `EnvironmentWorker` only.

*Forwarding the secret is right; the route is wrong.* In the sandbox-per-session pattern you do have to deliver the work-item secret yourself, unlike an in-process worker, which reads it from the work item. Set `ANTHROPIC_WORK_SECRET` on the one container that serves the session, or pass `work_secret=` explicitly. A shared volume is ruled out, and so is baking it into the image.

*Remove the debug line.* This value must stay out of logs. Anthropic issues it per session, and whoever holds it can post that session's events and can read and write the memory stores attached to the session.

*Set the environment key twice.* `ANTHROPIC_ENVIRONMENT_KEY` belongs on the client as `auth_token=` and on the worker as `environment_key=`. The client half is missing:

```python
client = AsyncAnthropic(auth_token=os.environ["ANTHROPIC_ENVIRONMENT_KEY"])
```

*Decide what happens to logs generally.* Retention and redaction of logs are the operator's tasks in a self-hosted setup. Once tool output lands on your infrastructure, Anthropic cannot enforce how long it is kept, so the launcher needs its own rules for what it records and when it deletes it.